# Troubleshooting guide: matching a Bedrock app's problems to course topics

A developer whose app calls Claude through Amazon Bedrock can use the Claude Academy course "Claude with Amazon Bedrock" to study a weak area. Each entry pairs a situation with the material that addresses it.

**Prompts are changed by guesswork.** Study the "Prompt engineering" module. It runs 6 lessons and focuses on prompting strategies, evaluation frameworks, and systematic testing approaches.

**Nobody can say whether a prompt's output is good.** The course shows how to build evaluation frameworks for prompts. It uses both code-based grading, where a program scores the output, and model-based grading, where a model does the scoring.

**Document search returns the wrong passages.** Turn to the "Retrieval Augmented Generation" module, a 10-lesson implementation guide for production RAG systems, which supply retrieved text to the model. Its retrieval topics include hybrid search with the BM25 keyword ranking method, multi-index architectures, reranking, and contextual retrieval. Text chunking and embeddings are covered as well.

**Responses need tuning in delivery or format.** Optimizing inference is a course outcome, taught through streaming, temperature control, and structured data extraction.

**The app uses only basic text requests.** The course teaches how to configure and optimize Claude's advanced features, among them prompt caching, vision capabilities, and extended thinking.

**Debugging takes up the team's time.** Learners are taught to use Claude Code, an Anthropic tool that accelerates development workflows, for automated debugging and task execution.